**Q: On what basis does WisdomAI say its answers can be trusted?**

The WisdomAI plugin's Claude marketplace listing rests the claim on three kinds of grounding: governed definitions, enterprise data and visible sources. It says every WisdomAI answer is grounded in all three, and that this makes an answer "trustworthy enough to run your business on." That statement is the listing's own claim about the product. The listing also describes a use in Claude for tracing an answer to its definitions and sources, with the example prompt "Which definition of net revenue was used, and what data did it come from?"